**Can I just put in a whole quarter on the Breakdown tab? And what do I have to set to get a table out of it?**

A full quarter won't fit in one range. On the Analytics **Breakdown** tab (beta) of the Claude government organization admin portal, the dates can span up to 31 days, so a quarter takes several ranges, such as one per month. For each range:

1. Set **First day** and **Last day**, keeping the range within 31 days.
2. Set **Group by**, **Each row covers**, and **Sort by**.
3. Click **Apply**.

The tab shows usage and estimated spend by member, product, or model. The dates you enter are UTC days, and they can lie more than 90 days in the past.